Next Steps is the final section of the math teacher plan in the `k12-lesson-differentiation` skill, from the repository anthropics/k12-teacher-skills. It gives one move for each of three groups:

```markdown
## Next Steps
**Got it (exit ticket passes):** [connect to forward standard or upcoming lesson]
**Almost there:** [targeted small-group or conferring move — specific gap to address]
**Needs re-teaching:** [specific reteach strategy or Tier 2/3 flag if gap is persistent]
```

The three labels match the buckets used to sort the exit ticket.